**Design note: moving a Claude Agent SDK research agent out of the notebook**

**Context.** Jupyter notebooks suit learning, while production systems need reusable modules. The Claude Cookbook shows the move by packaging its Python research agent, built on the Claude Agent SDK, as `research_agent/agent.py`.

**Public interface.** Callers need one import and one call:

```python
from research_agent.agent import send_query

result = await send_query("What is the Claude Code SDK? Only do one websearch and be concise")
```

`send_query()` is the main entry point for research queries, and it can be used from any Python script. Three chores happen inside the module without work from the caller: activity is displayed while the agent runs, context is reset when a new conversation begins, and the final response is rendered as styled HTML.

**Observability.** Two functions expose the agent's activity. `print_activity()`, which the module imports from shared utilities, shows in real time what the agent is doing. `get_activity_text()` extracts the activity as text, for custom handlers such as a logging or monitoring component.

**Output quality.** The module includes `RESEARCH_SYSTEM_PROMPT`, a system prompt that requires source URLs as markdown links grouped under "Sources:".

**Capacity planning.** An agent that receives images or large tool outputs depends on `max_buffer_size`, the `ClaudeAgentOptions` setting that caps message size. The Cookbook advises picking it from the workload: 10MB serves typical multimodal work, and processing large documents warrants more. The value is something to revisit, so buffer errors should be monitored and the size adjusted when they occur. A design can also avoid the load, since a description or a smaller thumbnail sometimes does the job of a full image.